The initiating-coverage skill in Anthropic's anthropics/financial-services repository instructs Claude not to start Task 5, Report Assembly, unless Tasks 1-4 (company research, financial modeling, valuation analysis and chart generation) are all complete. If any one is missing, Claude is told to stop immediately and tell the user which tasks must be finished first. The skill forbids creating placeholder content, substituting missing sections or assembling an incomplete report, stating that the report requires all inputs to be publication-ready.